**I gather a session can be granted a folder inside the temp directory even though temp is excluded, but not a folder inside other excluded paths. Correct?**

Yes, that matches how Anthropic Sandbox Runtime on Windows (alpha) checks session grants against the exclusions recorded with the user-profile read grant. When the exclusion is a protected path, a requested path is refused if it is the excluded path itself, lies inside it, or lies above it. The temporary directory is treated differently in one case only: the directory itself and anything above it are refused, while paths inside it are allowed. Paths above an exclusion count because a grant inherits downward, so an excluded store created again beneath such a path would carry the grant.